Three hours into a data-pipeline refactor, a data engineer notices that Claude Code has lost track of details it knew earlier in the afternoon. The conversation grew long and was condensed, and now she finds herself re-explaining things.

What she saw is compaction. When Claude Code compacts a long conversation, it drops a lot of detail. A hook, which is code that runs at a fixed point in the session, can put information back. The right one is a SessionStart hook with the `compact` matcher. It runs right after compaction, and what it prints goes back into context; on SessionStart, plain text printed with exit code 0 is added to context.

The tempting choice is PostCompact, which also fires after compaction, but it is the wrong one for re-injecting context. SessionStart with `"matcher": "compact"` is the hook whose output reaches the conversation.